Fifteen was the ceiling that Claude Code 2.1.186 placed on its maximum-retries variable. The changelog entry for that release directed people running unattended sessions to a different variable, `CLAUDE_CODE_RETRY_WATCHDOG`, which from version 2.1.199 also removes the ceiling. The variable that received the limit of 15 is `CLAUDE_CODE_MAX_RETRIES`.